An agricultural sensor maker is drawing up a checklist of which GitHub accounts Claude in Slack can be pointed at. One organization's app installation was suspended last month, and another has the app installed but was never linked anywhere else.

For Bundle repositories in the Claude Tag API, a beta available only to Claude Enterprise organizations, what matters is whether a GitHub organization is connected. The test depends on the host:

- On github.com, the organization has Claude's GitHub App installed and is connected in claude.ai.
- On a GitHub Enterprise host that's set up in claude.ai, the organization has that host's GitHub App installed.

A suspended installation doesn't count, and neither does a personal account. If the second organization is on github.com, it still needs connecting in claude.ai. On either host, the GitHub App reaches the repositories that its installation covers.